**Get Work Item: beta and version header values**

Get Work Item (`GET /v1/environments/{environment_id}/work/{work_id}`) is in beta on the Claude API. It returns one unit of work from a self-hosted environment. Its example requests, on the Claude API, Claude Platform on AWS and Claude Models on Google Cloud (Anthropic managed) alike, send the same pair of headers:

```bash
-H 'anthropic-version: 2026-10-21' \
-H 'anthropic-beta: managed-agents-2026-04-01'
```